Tariq coordinates volunteers for a food bank and has a sticky note listing the nine clicks needed to post a new shift on the scheduling site. He wants Claude to take over that sequence after watching him do it.

In Claude in Chrome, he can record the workflow from the classic side panel:

1. Click the record icon in the extension panel.
2. Perform the steps he wants Claude to learn, here posting a shift.
3. Stop recording when finished.
4. Save the workflow as a shortcut for future use.

A shortcut is a saved set of instructions that Tariq can call up later by typing "/" in the chat. Recording isn't possible when the side panel runs as a Claude Cowork session. In that case he clicks the three dots in the panel's upper right corner and selects "Switch back to classic" first.